**Compliance control in Claude Code self-hosted environments**

Self-hosted environments, a public beta for Team and Enterprise plans, execute Claude Code cloud sessions on infrastructure your organization operates. Their compliance benefit is specific: repository checkouts and build artifacts remain on infrastructure you control. The benefit does not extend to session content, which still goes to `api.anthropic.com`. Self-hosted environments are also unavailable to organizations that have Zero Data Retention enabled or the HIPAA configuration applied.